"Where does my token function plug in?" asks an engineer writing a concert-venue seating assistant in Go. His code can fetch a JWT-SVID (a signed SPIFFE identity token) with go-spiffe, and he was about to hand-write the step that trades it for Claude API access.

The Anthropic Go SDK, `github.com/anthropics/anthropic-sdk-go/v2` with its `option` package, performs that Workload Identity Federation exchange itself. `option.WithFederationTokenProvider` takes the function together with four IDs held in `option.FederationOptions`:

```go
source, err := workloadapi.NewJWTSource(ctx)
if err != nil {
	panic(err)
}
defer source.Close()

fetchJWTSVID := func(ctx context.Context) (string, error) {
	svid, err := source.FetchJWTSVID(ctx, jwtsvid.Params{Audience: "https://api.anthropic.com"})
	if err != nil {
		return "", err
	}
	return svid.Marshal(), nil
}

client := anthropic.NewClient(
	option.WithFederationTokenProvider(fetchJWTSVID, option.FederationOptions{
		FederationRuleID: os.Getenv("ANTHROPIC_FEDERATION_RULE_ID"),
		OrganizationID:   os.Getenv("ANTHROPIC_ORGANIZATION_ID"),
		ServiceAccountID: os.Getenv("ANTHROPIC_SERVICE_ACCOUNT_ID"),
		WorkspaceID:      os.Getenv("ANTHROPIC_WORKSPACE_ID"),
	}),
)

message, err := client.Messages.New(ctx, anthropic.MessageNewParams{
	Model:     anthropic.ModelClaudeOpus5_6,
	MaxTokens: 1024,
	Messages: []anthropic.MessageParam{
		anthropic.NewUserMessage(anthropic.NewTextBlock("Suggest seats for a group of six")),
	},
})
```

Requests go through `client.Messages.New` in the ordinary way, here with Claude Opus 5.6. The SDK invokes the provider before each exchange.